A food-truck ordering bot tells Claude before every customer message which items are sold out. By lunch's end the history holds dozens of stale notices, and the developer has begun deleting old ones by hand.

Turn-scoped system messages, in beta on the Claude Platform since September 1, 2026, remove that chore. Send the `mid-conversation-system-clear-at-2026-08-21` beta header and set `clear_at` on a mid-conversation system message:

```json
{
  "role": "system",
  "content": "Sold out right now: fish tacos.",
  "clear_at": "next_user_message"
}
```

The message renders for the current turn only. Afterwards it stays in the history at no token cost, so the bot leaves it where it is. Per-turn reminders of this kind don't accumulate, and they don't invalidate the prompt cache or later thinking blocks.